# Incident review: 400 errors in a log-analysis agent on Claude Sonnet 5.5

*An illustrative incident.*

**Symptom.** Following a cost-reduction release, the agent's Claude API requests began failing with 400 errors partway through sessions.

**What the release changed.** It introduced two history edits in application code. One shortened old log-search results between tasks. The other removed thinking blocks from stored assistant turns before resending them.

**Where the first idea came from.** The team copied a prune that Anthropic measured: a small client-side function that, at every task boundary, turned search results of over 2,000 characters into one-line extracts. It cut 39% from a long issue-triage run, though little or nothing from a 20-issue run. That result came from an earlier model without preserved thinking.

**Cause.** Claude Sonnet 5.5 has preserved thinking, as do Claude Haiku 5.5, Claude Opus 5.5 and Claude Fable 5.2. On these models, rewriting a tool result invalidates the thinking blocks that come after it, and the API can reject the request with a 400 error. The second edit carried its own risk: dropping thinking blocks from assistant turns can fail a request or raise the output tokens it consumes.

**Remediation.**

1. Delete the function that shortens log results.
2. Turn on server-side compaction, which keeps the loop from carrying its whole history forward. The API does not treat it as rewriting a tool result, and the same holds for server-side context editing.
3. Resend assistant turns exactly as received, thinking blocks included.

**Open item.** Turns retained after a compaction's summary are a special case. Separate rules govern when their thinking goes back and when it is removed, and such a request can still fail, so the team will review that code path against those rules.